Installers for a solar company export a roof survey at the end of each visit, and an agent turns it into a panel layout. The backend developer has been stuffing the survey's contents into the prompt and wants to hand it over as a file.

The Upload operation of the Files API on Claude Platform fits, because files uploaded there can be used as session resources in Claude Managed Agents. Over HTTP, the request is `POST /v1/files`. The TypeScript SDK offers the same operation in its beta namespace and takes an object with a `file` property:

```ts
const uploaded = await client.beta.files.upload({ file });
```

Here `file` holds the survey. Once stored, it appears in `GET /v1/files`, which returns all files uploaded to the account when no filter is given. Adding the `scope_id` filter narrows that list to what a session wrote to `/mnt/session/outputs/`, so use the unfiltered list to look for uploads.